Months ago, Kwame switched off the option that makes his coding sessions reachable from his phone automatically. Now he works on a larger engineering team and wants his setup to follow whatever his organization has decided.

The option he changed is **Enable Remote Control for all sessions** in Claude Code's `/config`. Remote Control links a session running on his machine to claude.ai/code and the Claude app. Besides `on` and `off`, the option accepts `default`, which suits his goal. Choosing `default` removes his own choice. Claude Code then follows the admin default of his organization when one exists, and falls back to Claude Code's own default otherwise. If the default that applies to him is on, Claude Code asks him in a terminal session before it turns auto-connect on.